Two questions should be settled before a scientist hands any work to an AI: what the collaboration will look like, and which data the scientist is comfortable letting it see. The answer to the second becomes a set of sharing rules, which a later exercise applies when the learner picks a problem to discuss with Claude. This advice comes from the "Lay the groundwork" section of Claude Academy's AI Fluency for Scientists (beta).